Getting work started during a video call, while people are still talking, is the purpose of a beta that Anthropic announced on November 12, 2026. Claude takes a place on the call where the other participants can see it, keeps up with what is being discussed and begins the tasks that come up. The product that does this is called Claude Meetings.